**Passing comfortably while paying for reasoning and tool use**

A data-cleaning agent on the Claude API clears its eval with margin, and its token profile is mostly thinking and tool calls. Some capability can be given up for savings, but only in single steps, with the eval rerun after each one. A cheaper model tier is the last resort. Before it comes a look for a newer model within the current tier, and before that comes the opening move, which is lowering `effort`.